**One wrong server value is enough to refuse**

Take a request to a Claude connector's authorization server where the parameter names the developer's server, such as `https://mcp.example.com`, while the claim inside the signed identity assertion names a server that isn't the developer's. The request must be refused, and the same holds with the values swapped. Each `resource` value that is present, claim or parameter, has to be one of the developer's servers. The rule belongs to Enterprise Managed Auth, which connects users on Claude Team and Enterprise plans without OAuth consent screens.